Application code that records an ID for each successful Claude call made through a Google Cloud project can take it from the response headers. On Claude Models on Google Cloud (Anthropic managed), where Anthropic runs the Claude API, responses that succeed carry this value in a header called `request-id`.